The Anthropic Ruby SDK and the Anthropic Rust SDK share the package name `anthropic` on different registries. On RubyGems it is the Ruby client for the Claude API, latest version `2.25.0`, with Sorbet types and streaming helpers. On crates.io it is the Rust client, latest version `0.5.0`, an async client with typed requests and errors. The Rust SDK is in beta.